The Claude marketplace listing for Ratehub Mortgage, a plugin that compares Canadian mortgage rates, offers three prompts under the heading "Try asking." The first is "What are the lowest mortgage rates in Ontario right now?" The second is "What is the best 5-year fixed rate from top 6 banks?" The third is "Show me the best variable rate options for a $600K mortgage in B.C".